**Q: For our preserved-thinking migration report, do I just add up all the mismatch entries in the responses?**

Split them, because two checks report in the same Claude API response. `prefix_binding_mismatch` means something before a thinking block (system prompt, tools or earlier messages) changed between requests. That is the sole metric for edits made by your harness, and the one your fixes should bring to zero on the test slice. `model_binding_mismatch` comes from a separate check and appears when a conversation moves to a model that cannot read a thinking block. Count those apart from prefix breaks. Don't omit them from the report, though: they represent reasoning that was lost, so state them as their own figure alongside the prefix count.